Checking an incoming Identity Assertion JWT Authorization Grant (ID-JAG) against issuers that are trusted per tenant, then handing back its own access token, is how one vendor acts as authorization server for an MCP server under Enterprise-Managed Authorization. The same vendor also produces ID-JAGs for agents by token exchange, through its Agentic Identity Hub. That vendor is Descope, and its issuing and accepting roles each have Available status.